Portfolio data already loaded in Python can reach Anthropic's `xlsx` Excel skill as part of the prompt text. The Claude Cookbook's financial Skills notebook interpolates it into an f-string and picks the conversion by data shape. A table of holdings in a pandas DataFrame goes through column selection, `.head(10)` and `.to_string()`. A dictionary such as sector allocation is serialized with `json.dumps` and `indent=2`.

```python
portfolio_df[["ticker", "name", "shares", "current_price", "market_value",
              "unrealized_gain", "allocation_percent"]].head(10).to_string()
json.dumps(sector_allocation, indent=2)
```